# Async tools on Claude Platform: what the application's loop does

A slow tool, such as one that runs a test suite, can take minutes to finish. Async tools on Claude Platform let an application run that work in the background, on models that support the feature. The application's loop talks directly to the Messages API and has four jobs:

1. Run the slow tool in the background.
2. Answer wait calls, which are Claude's calls to a tool named `wait`.
3. Send late results, which are the final results of background calls, delivered after the work finishes.
4. End every call that the loop itself stops.

Developers write this loop themselves because the SDK's tool runner has no support for async tools.

Nothing in a tool's definition has to mark it as slow. Anthropic's example program has a slow tool, `run_tests`, and a quick tool, `list_packages`. Each is declared with `name`, `description` and `input_schema`, and neither has an async-specific field. The difference lies in how the loop handles them: `run_tests` goes to the background, and `list_packages` is answered right away.

The one entry with a different shape is the wait tool, which comes last in the same list. In Python:

```python
tools = [
    {
        "name": "run_tests",
        "description": "Run the test suite of one package. A run takes minutes.",
        "input_schema": {
            "type": "object",
            "properties": {
                "package": {"type": "string", "description": "The name of the package"}
            },
            "required": ["package"],
        },
    },
    {
        "name": "list_packages",
        "description": "List the packages in the repository.",
        "input_schema": {"type": "object", "properties": {}},
    },
    {"type": "wait_20261101", "name": "wait", "max_wait_seconds": 600},
]
```

That final entry carries three fields: the type `wait_20261101`, the name `wait`, and `max_wait_seconds`, which the example sets to 600.